Priya runs the autoscaling layer for her company's Claude Code self-hosted environment, a public beta on Team and Enterprise plans. After she entered her internal GitHub Enterprise Server hostname into the orchestrator's settings, she found that one connection never opens and is attempted over and over.

The cause is `--scm-connector-host`. The orchestrator, the optional process started with `claude self-hosted-runner orchestrator` that launches runners as sessions queue, has an SCM connector that isn't available. With that flag set, the connection doesn't open and the orchestrator keeps retrying. Each attempt sends its existing environment secret, and the retries use exponential backoff capped at 30 seconds plus jitter.

Her sessions aren't blocked, because runners still start as sessions queue. Priya should remove `--scm-connector-host` and leave every other `--scm-connector-*` flag unset.